`"max"` is the `output_config.effort` value to use on Claude Fable 5.2 when recording Claude API conversations for a preserved-thinking test. Raised effort makes the captured assistant turns hold thinking blocks, which gives the API something to verify on replay. Driving the conversations with tasks that need reasoning achieves the same thing. Both techniques are meant for captures made specifically to test the harness, the code that builds the requests. Everything else in each request stays as production sends it.